An argument late in a modernization over whether a given change is "correct" can trace back to a question nobody settled at the start: keep behavior fixed on a new stack (a transform) or rebuild with modified behavior (a reimagine). Staff closest to production tend to prefer the first, to contain risk. Engineers who have lived with the codebase and want tech debt paid down, along with business stakeholders naming new requirements, often prefer the second. Both views are reasonable, and early consensus costs some friction but streamlines the whole project, say Anthropic's forward deployed engineers in their September 2026 code modernization guide.